A people operations director has seen software licenses handed out widely and then ignored. Before backing an AI rollout beyond one department, he wants proof that non-technical staff keep coming back after the first week.

Anthropic's case study on Mercado Libre reports both reach and continued use. After finance adopted Claude Cowork, it spread to marketing, HR, legal, compliance, and the business and commercial teams. It reached more than 26,500 people across these teams, and 78% of them were active every week at the time of the case study. The weekly figure is the one that addresses the director's doubt. The case study adds an example of staff acting on their own: some Mercado Libre procurement teams built their own Claude-powered agents to field supplier questions, without involving IT.